**Q: My understanding is that when a client mentions a hearing during intake, the legal-clinic plugin has to give me a ready-made command for logging it. Correct?**

Yes. In Anthropic's claude-for-legal legal-clinic plugin, Step 7 of the `/legal-clinic:client-intake` skill makes a copy-paste-ready `/legal-clinic:deadlines --add` block "a required deliverable, not a suggestion" whenever the intake surfaces a deadline. That covers an answer due, a hearing, a statute-of-limitations cutoff, a cure period, a filing or notice window, an ICE check-in, a removal hearing, an eviction court date, or a protective order renewal. The purpose is to save the student from re-transcribing the deadline into the plugin's deadlines skill. If an intake surfaces no deadline, the skill tells Claude to omit the Deadlines to log section instead of fabricating one.